A `404` from the Claude Admin API under `/v1/organizations/webhooks` is what an organization gets when the organization webhooks beta isn't turned on for it. Check HIPAA readiness first: if it's enabled, the feature is unavailable, even when the organization can use customer-managed encryption keys, because the earliest matching case decides. Otherwise, being able to use customer-managed encryption keys means organization webhooks are included. Having only customer-owned storage isn't enough, so that organization, like all remaining ones, asks its Anthropic account team for access.